# Review: tightening a Claude Code `/goal` condition

A teammate proposed this condition for `/goal`, the Claude Code command that has Claude keep taking turns until a model, the evaluator, finds the condition satisfied:

```text
/goal the auth code works properly
```

**Comment 1: nothing here can be demonstrated.** The evaluator neither runs commands nor opens files. It rules only on what Claude has surfaced in the conversation, so the wording has to describe something Claude's own output can show. "All tests in `test/auth` pass" qualifies, because Claude runs those tests and the outcome lands in the transcript where the evaluator can read it.

**Comment 2: three ingredients are missing.** Conditions that survive many turns usually name one measurable end state (a test result, a build exit code, a file count, an empty queue), say how Claude should prove it ("`npm test` exits 0", "`git status` is clean"), and list constraints on what must not change along the way ("no other test file is modified").

**Comment 3: the run has no bound.** A limit on duration goes inside the condition itself as a turn or time clause, such as `or stop after 20 turns`. There is ample room for it, since a condition may be up to 4,000 characters long.

**Suggested revision:**

```text
/goal all tests in test/auth pass, shown by npm test exiting 0, and no other test file is modified, or stop after 20 turns
```

**Comment 4: applying the fix.** The vague goal doesn't need to be cleared first. A session allows only one active goal, and running `/goal` with the revised condition replaces the existing one. For the same reason, two requirements that should both hold must be written into one condition rather than set as two goals.